**Owner control of Claude's browsers on Team and Enterprise**

The built-in browser in Claude Desktop and the Claude in Chrome extension are the two options for letting Claude browse that an owner controls on Team and Enterprise plans. A member who finds that one of them is missing should ask an admin to check the organization's settings for browser use.